**Claude Code on a company plan, and seeing who uses it**

*Two questions. Can our engineers use Claude Code under our organization's plan rather than on their own? And can I tell whether anyone is actually adopting it?*

Yes to both. Claude Code can be used with a Team or Enterprise plan, and Anthropic provides configuration and deployment guidance for these organizational plans. For your second question, the feature is Claude Code Usage Analytics, which lets administrators track adoption and usage across the organization. If the numbers show that people need help getting started, Claude Academy has a self-paced course on Claude Code workflows called Claude Code in Action that you can share with the team.